**The `tools` list with several schemas**

The `tools` list holds the schema of every tool that Claude may use during a conversation. Passing several schemas together in that list tells Claude about all of them. The Claude Academy course on Claude with Google Cloud's Vertex AI does this in Python inside its `run_conversation` function, calling the course's own `chat` function with three schemas for a reminder system:

```python
response = chat(messages, tools=[
    get_current_datetime_schema,
    add_duration_to_datetime_schema,
    set_reminder_schema
])
```